When a bar chart has only a few categories, its bars can stretch across the whole figure, so their width should be limited; a two-bar chart should not run from one edge of the canvas to the other. Ordering follows value, with an exception for categories that already have a natural order. These two bar-chart defaults are part of the graphing skill in the claude-tag-data-viz plugin from the anthropics/claude-tag-plugins repository.